**A teammate sent me a trace link with `/workspaces/default/` in it and the Console can't find the Managed Agents session. Shouldn't it forward me to the right workspace?**

It won't. The Anthropic Console performs no automatic redirect here, and it has no workspace-agnostic route to a session. When a `default` link points at a Claude Managed Agents session that lives in another workspace, the result is the "Session not found" page.

Click **Search workspaces** on that page and it will locate the session. To fix the link itself, replace `default` with the ID of the workspace that the API key belongs to, which is visible in the Console URL bar:

```
https://platform.claude.com/workspaces/{workspace}/agents/sessions/{session_id}
```

Reserve `default` for keys from the organization's Default workspace.